Data whose keys vary from one input to the next is better modeled as an array when requesting schema-constrained output from the Claude API. If the keys are known, the schema should name them on the object. These two changes are the fixes for the structured outputs symptom in which a field comes back as an empty object.